**Worked example: a spelling game at Super Teacher**

Super Teacher is an AI tutoring platform for elementary schools that uses Claude to help build its software. One project, recounted by founder Tim Novikoff in Anthropic's case study on the company, shows what the change in development speed looked like.

**The task.** An engineer needed to create a spelling game similar to one he had built years earlier.

**The alternative.** Coding the game from scratch would have meant weeks of work.

**What the engineer did.** He described what he needed to Claude.

**The result.** "Within hours, the game was 80% complete," Novikoff said. He added, "This kind of acceleration allows us to focus on enhancing the educational experience rather than on the basic implementation."

**How it relates to the wider figures.** The case study reports that Claude cut development time from weeks to hours for many of Super Teacher's projects. It also reports that Claude automated 80% of the initial development work for software components and made the engineering and content teams 2x more productive. The number 80% therefore appears in two separate claims: one describes how complete this single game was within hours, and the other describes the share of initial component development that Claude automated.

**The constraint on speed.** Novikoff said that Claude makes the engineering team and lesson creators more productive without compromising the company's commitment to safety and quality. In his words, "We take no risks with children, or their data and privacy."